**`additionalProperties: false` for parameterless MCP tools**

`{ "type": "object", "additionalProperties": false }` is the recommended `inputSchema` for a Model Context Protocol (MCP) tool that has no parameters, according to specification 2026-07-28. The `inputSchema` field is the JSON Schema for a tool's parameters, and this form explicitly accepts only empty objects. A shorter form, `{ "type": "object" }`, is valid as well, but it accepts any object, including one that has properties.

```json
"inputSchema": { "type": "object", "additionalProperties": false }
```